An online furniture shop receives a flood of customer messages, and Devon maintains a brittle keyword list that sorts them into "delivery", "returns" and "other". He wants a model to do the sorting, but at this volume he worries about cost and delay.

Claude Haiku is the tier for this. It is the fastest and lowest-cost Claude tier, suited to high-volume, low-complexity work such as classification, extraction and routing. Sorting messages into categories is classification, and pulling out an order number is extraction. The current Haiku model is Claude Haiku 4.5, selected on the Claude API by setting the `model` parameter to `claude-haiku-4-5`.

Claude Haiku 4.5 is optimized for speed and cost efficiency rather than maximum intelligence. Devon should check it on 20 or 30 real messages and step up to Claude Sonnet 5 if the quality doesn't hold.